The `citations` field of a web fetch tool definition in the Claude Messages API enables citations for the content that Claude fetches. It is optional and takes an object whose `enabled` key is set to `true`. Web fetch in the Claude Managed Agents toolset comes without this field.

```json
{
  "type": "web_fetch_20250910",
  "name": "web_fetch",
  "citations": {
    "enabled": true
  }
}
```